**If most of my prompt is served from cache, does that free up space in Claude's context window?**

It doesn't. Cached input still occupies the context window, which is the text the model can reference while generating a response. When you use prompt caching on the Claude API, the response's `usage` field splits the input count across three values: `input_tokens`, `cache_read_input_tokens`, and `cache_creation_input_tokens`. All three count toward the window. To see how much room your input took, add them together:

```
input_tokens + cache_read_input_tokens + cache_creation_input_tokens
```

Reading any one of these values alone can understate how full the window is. The output Claude generates for the turn also counts, on top of that sum.